**New to this. Which environment variable makes Claude Code use Google Cloud or Microsoft as its provider?**

There are two choices on the Google side and one for Microsoft:

- `CLAUDE_CODE_USE_VERTEX` selects Google Cloud's Agent Platform.
- `CLAUDE_CODE_USE_ANTHROPIC_GOOGLE_CLOUD` selects Claude Models on Google Cloud (Anthropic managed).
- `CLAUDE_CODE_USE_FOUNDRY` selects Microsoft Foundry.

The naming can trip people up. The variable for Google Cloud's Agent Platform contains the word `VERTEX`, while the one with `GOOGLE_CLOUD` in its name belongs to the Anthropic-managed offering. As with other Claude Code environment variables, you can define your choice in the shell before launching `claude`, or under the `env` key of a `settings.json` file.